A JavaScript contractor adding Zoom sign-in to a client's project needs code that produces a random secret and its hash in the right encoding.

These are the parameters of PKCE (Proof Key for Code Exchange), a security extension to OAuth 2.0. The `code_verifier` is the random secret of 43 to 128 characters, and the `code_challenge` is its SHA256 hash. The PKCE guide in the Zoom plugin (anthropics/knowledge-work-plugins) generates both with the `crypto` module:

```javascript
const crypto = require('crypto');

function generatePKCE() {
  const verifier = crypto
    .randomBytes(32)
    .toString('base64url');

  const challenge = crypto
    .createHash('sha256')
    .update(verifier)
    .digest('base64url');

  return {
    code_verifier: verifier,
    code_challenge: challenge
  };
}
```

The verifier is 32 random bytes encoded as base64url with no padding. The challenge is the SHA256 digest of that string, also in base64url. The app keeps the verifier secret and sends the challenge to Zoom in the authorization request.